Verifying a lightweight eval report for a Claude app comes down to two questions. Do the variant count and case count in the header equal what was actually run? Does each variant's column contain numbers? An empty column means either that no rep of that variant finished with an ok `status`, or that scores were not written as a `{metric_id: number}` dict in `grade`. These are the checks for the claude-api skill's lite report, built by `build-report-lite.mjs`.